To get the most heavily optimized emoji GIF for Slack once a smaller file has been asked for, three settings are used together: colors limited to 48, the auto-optimizing emoji mode switched on, and duplicates removed.

```python
builder.save('emoji.gif', num_colors=48, optimize_for_emoji=True, remove_duplicates=True)
```

Here `builder` is a `GIFBuilder` that holds the frames. This call is the example of maximum emoji optimization given by the slack-gif-creator skill in Anthropic's anthropics/skills repository.